**Q: A coworker says we should build an "MCP server" for Claude, but our users keep asking for a "connector." Are those two separate projects?**

No, they are one project seen from two sides. An MCP server is a program that gives Claude tools it can call. People who use Claude see that same program as a connector. You write and run the server as a developer, and your users meet it under the other name.

Anthropic's quickstart "Build your first MCP server for Claude" shows a small case: a JavaScript program offering a single tool, `roll_dice`, which Claude calls. A tool here is a function that the server offers to Claude. So when your users request a connector, the thing you build for them is an MCP server.